Wen is writing a small checker that reads an agent's vendor choice and compares it with the order that follows. She needs to know which fields to look for and which one carries over.

The `supplier-selection` skill in Anthropic's StockPilot workshop (repository anthropics/cwc-workshops) has Claude return its pick as a JSON object with four fields. The skill's own example is:

```json
{"supplier_id": "SUP-03", "unit_price": 21.40, "lead_time_days": 7, "score": 0.81}
```

`supplier_id` identifies the chosen supplier, `unit_price` and `lead_time_days` give its price and lead time, and `score` is the result of the skill's weighted ranking of price, lead time and reliability. The skill then tells Claude to use that `supplier_id` in the purchase order. With the example output above, Wen's checker would confirm that the purchase order names SUP-03.